**What Claude Code calls entries like `/teleport`**

An entry such as `/teleport`, which pulls a cloud Claude Code session into your local terminal, is called a command. Many readers know this category as slash commands, the name it carried before Claude Code's product copy stopped using "slash". Anyone looking up the topic in the Claude Code docs should search for "commands".